**How do I enable compaction from Rust? I can't find it on `client.messages()`.**

You won't find it there, because compaction is a beta feature of the Claude API. In the Rust SDK (the `anthropic` crate, itself in beta), you reach it through `client.beta().messages()`, which takes the types in `anthropic::types::beta::messages`. Import `MessageCreateParams` from that module too: it has no `Beta` prefix, but it is the one the beta client expects.

The request also needs the beta header `compact-2026-01-12`. Setting a beta field doesn't add the header for you, so call `add_beta()`:

```rust
use anthropic::types::beta::messages::{BetaMessageParam, MessageCreateParams};

let params = MessageCreateParams::new("claude-opus-5-6", [BetaMessageParam::user("Hello")], 16000)
    .add_beta("compact-2026-01-12");
```

The compact edit itself is then set on these params with `.context_management(...)`.